**Q: I'm new to administering Claude Enterprise and keep seeing "Connector Request Block" in the API. What does one of these actually do?**

A Connector Request Block stops the members of your organization from asking for one directory connector, meaning one connector listed in the connector directory. Each block concerns a single connector. In Claude's Connectors API the object is called `BetaConnectorRequestBlock`, and you read one with `GET /v1/organizations/connector_request_blocks/{directory_connector_id}`.

The Connectors API is in beta and requires the header `anthropic-beta: ce-connectors-2026-09-16` on every request. It is limited to Claude Enterprise organizations, and it is unavailable to Claude Platform (Claude Console) organizations and to organizations with HIPAA readiness enabled.